Kwame collects Claude Code tips from forums and screenshots. Several commands for managing add-ons get rejected when he tries them, and he wonders whether his installation is broken.

Several plugin command spellings are in circulation that Claude Code doesn't have, and the rejection usually says so. In a session, the reply is `Unknown command: /<name>`. From the `claude` binary in the shell, it is `error: unknown command '<name>'` or `error: unknown option '<flag>'`. The fix is to switch to the real command. For example, `/install <plugin>` becomes `/plugin install <plugin>@<marketplace>`, and the `--project` flag becomes `--scope project`. Not every wrong spelling produces an error: `/plugin add <source>` typed in a session opens the `/plugin` panel on the **Discover** tab, when `/plugin marketplace add <source>` is the command that adds a marketplace, a catalog of plugins.